Research preview tunnels in claude.ai have a version requirement for the Claude Enterprise MCP tunnel checks, such as the connection check and the tool call test. Those instructions cover them only from release 3.0.0 onward. You can recognize such a tunnel from its page: it carries a **Beta** badge, it shows **Beta token**, or it lacks a **Connect tokens** section. If the install runs an older release, follow the procedure for upgrading from research preview, or contact your Anthropic account team.